**Q: Does per-message effort need opting in, or is it on by default?**

You have to opt in. Per-message effort, which changes Claude's effort level partway through a conversation by means of a `system` message, is in beta and requires the value `mid-conversation-output-config-2026-07-01`.

Send that value as a beta header. In the Python SDK, it goes in `betas` on `client.beta.messages.create`:

```python
betas=["mid-conversation-output-config-2026-07-01"]
```

The Amazon Bedrock InvokeModel API (`bedrock-runtime`) is the exception: there, the value belongs in the `anthropic_beta` array of the request body instead of a header.

Without the header, the request fails with a 400 error reading `messages.N.output_config: Extra inputs are not permitted`. The `N` is the index of your `system` message within `messages`.